**Q: Curious about something: when Claude writes a script that uses my tools, what do those tools look like from inside the script? Keyword arguments? Parsed objects coming back?**

Neither, in the Claude Cookbook's programmatic tool calling (PTC) example of November 24, 2025. PTC lets Claude call your tools from code running in the code execution environment. In that run on `claude-sonnet-4-6` (Claude API, beta `advanced-tool-use-2025-11-20`), the Python that Claude wrote treated each tool as an async function taking a single dict of inputs and returning a JSON string:

```python
team_members_json = await get_team_members({'department': 'engineering'})
team_members = json.loads(team_members_json)
```

The script awaited the call and then parsed the string with `json.loads`. Keyword arguments appeared on the client side instead, where the tutorial ran the local function with `tool_functions[tool_name](**tool_input)`.